**Worked example: forty tool calls in `02_programmatic_tools.py`**

This example follows the programmatic tool calling program from the Building blocks code-along in Anthropic's `anthropics/cwc-workshops` repository.

**Preparation.** With Python 3.10 or newer, clone `https://github.com/anthropics/cwc-workshops`, move into `cwc-workshops/building-blocks`, create and activate a venv, run `pip install -r requirements.txt` and export `ANTHROPIC_API_KEY`. Then run `python check.py`, which should print three lines that start with `ok` and tells you what to do if something is wrong.

**First run.**

```bash
python 02_programmatic_tools.py
```

The task involves forty calls to `vehicle_route_get`, a tool that belongs to the developer. Because the tool is marked `allowed_callers`, Claude writes one piece of Python that makes all forty calls from the sandbox, replacing forty trips through the model. Those calls arrive at the developer's process as ordinary `tool_use` blocks, many at once. What returns to the model is only the script's printed output. Read the code Claude wrote, then note the tool-call and request counts on the last line.

**Second run.** Edit the program's one setting and run it again:

```python
FROM_CODE = False
```

The answer stays the same. The difference is that all forty results now land in the context. Compare the last line of this run with the last line of the first.

**Requirement.** The Building blocks README lists programmatic tool calling as generally available. A request that uses it must also include a code execution tool of version `20260120` or later.